**Naming a deployment and choosing its preview renderer in Claude Desktop**

Administrators of third-party (3P) Claude Desktop deployments gained two kinds of customization in the 2026-07-21 release, v1.24012.0. To show their own label in the sidebar and account menu, they set `deploymentDisplayName`, and they could add a subtitle with the optional `deploymentDisplaySubtitle`. Previews of artifacts and files went through an Anthropic-hosted renderer by default. An administrator who wanted a different HTTPS origin to render those previews named it in `userContentRendererUrl`.